**One data type for both kinds of Claude Tag proxy rule**

*Modeling Activity Feed events in our codebase. Do I define one record for domain entry rules and another for Bundle credential rules?*

One record covers both. In Claude Tag event names, a proxy rule is either a domain entry or the hosts and paths that get a Bundle credential, and a credential's rule events have the same fields as a domain entry's: `hosts`, `ports`, `methods`, `hosts_truncated`, `ports_truncated`, `path_pattern_count` and `action`. You will see both kinds under `ccr_agent_proxy_rule_created` and `ccr_agent_proxy_rule_updated`, because adding a credential or changing its hosts or paths records rule events too. Neither kind carries a secret or path text. The Claude Tag API is in beta and restricted to Claude Enterprise organizations.